Before promoting a new image for the runners that execute Claude Code cloud sessions inside its network, an organization can confirm that the image works. That verification runs in CI as a smoke test, and it is how a self-hosted environment gets tested end to end. Self-hosting, in which sessions run on infrastructure the organization operates instead of Anthropic's, is available as a public beta to Team and Enterprise plans and starts out disabled.